**An issue link points to the wrong site**

Mei's game studio keeps its code on gitlab.com, but the project depends on a physics library hosted on github.com. Claude mentions an upstream bug as `physlib/core#31` in her Claude Code session. She clicks, expecting GitHub, and lands on `https://gitlab.com/physlib/core/-/issues/31`.

Claude Code picks the host for an issue reference link from the repository it identifies through your git remote. Where the repository named in the reference actually lives plays no part. Mei's remote is on gitlab.com, so each `owner/repo#123` in her session gets a gitlab.com address, including references to projects hosted elsewhere.

For an issue on another host, she should open it on that site directly. References to repositories on the same host as her remote get an address on the right site, and are clickable when the terminal supports hyperlinks.